Several tools in one Python MCP server can need the same HTTP calls, error handling and output formatting, and that code should exist once. HTTP requests go through a shared API client, errors through centralized utility functions, and markdown or JSON field selection and formatting through shared code. Business logic moves into dedicated, composable functions, and operations used by multiple tools become reusable helpers. Anthropic's mcp-builder skill makes this a requirement in its Python guide under the heading "Code Composability and Reusability".